Getting a sheet out of Claude as a file means exporting it in one of two formats, .xlsx or CSV, and carrying the work on in a different tool is what "Send to" is for. In the other direction, data can arrive from a CSV file, from Excel, or from Google Sheets by import, or be pasted from Excel or Google Sheets. These options belong to Claude Sheets, the spreadsheet built into Claude, in beta on Pro, Max, Ultra, Team, and Enterprise plans.